**Responding to a slow MCP request without blocking**

When a Model Context Protocol server that supports the Tasks extension sees that a request from an opted-in client will take a long time, order matters: it durably creates the task first and sends the response second. That response tells the client how to identify the task (`taskId`, which is unique), its initial status, its TTL (`ttlMs`), and how often to poll (`pollIntervalMs`). These fields make up the `Task` object, returned with `resultType: "task"`.